**I assumed that the PubMed connector for Claude can pull the complete text of any paper it finds. Is that right?**

No, that holds only for some papers. The PubMed connector for Claude can access full-text content when the article is available in PubMed Central (PMC), the full-text archive that the connector provides access to alongside PubMed's biomedical citations. If a paper isn't in PMC, the connector doesn't offer its full text.

Full-text access is one of several things the connector does. It can also search for articles, retrieve their metadata and abstracts, and find related research. The PMC condition in the Claude marketplace listing is attached specifically to full-text content.